# Waits and retries compared: Claude Code 2.1.292 and 2.1.293

Several changes in these two Claude Code releases concern how long the tool waits and when it tries again. They differ in who is affected and in whether a setting is involved.

| Situation | Version | Change | Setting |
|---|---|---|---|
| A request is overloaded (529) | 2.1.292 | The retry backoff can use a longer base delay | `CLAUDE_CODE_OVERLOADED_RETRY_BASE_DELAY_MS` |
| A local (stdio) MCP server connects | 2.1.292 | Protocol version 2026-07-28 is negotiated by default | `MCP_PROTOCOL_NEGOTIATION=legacy` opts out |
| A stdio server ignores the newer protocol check | 2.1.292 | Remembered for 7 days after one slow connect | None listed |
| A Team or Enterprise organization starts up | 2.1.293 | Policy and managed settings fetched earlier; a stalled request retried after 3 seconds | None listed |
| No session is in use | 2.1.293 | claude.ai skill syncing checks about every 40 minutes instead of every 10 | None listed |

The rows do not all move in the same direction. The startup change for Team and Enterprise organizations and the 7-day memory for older MCP servers were listed as startup improvements: a remembered server is connected the older way without the wait. The skill-sync change lengthened an interval, and only while no session is in use. The 529 variable is the one timing here that a user sets, and its purpose is a longer base delay for the backoff.

The stdio protocol default applied to every install, including those on Bedrock, Vertex and Foundry.